**Q: I've built single-tenant Zoom integrations before. For a Marketplace app, am I right that each API request has to carry the specific customer's own token?**

That is how the partner-built Zoom plugin for Claude (`anthropics/knowledge-work-plugins`) does it in its Marketplace Publishing & ISV Guide. A `ZoomAPIClient` class is constructed with a customer's account ID, and every request first fetches a valid token for that account:

```javascript
async request(method, endpoint, data = null) {
  const token = await getValidToken(this.accountId);
  
  const response = await axios({
    method,
    url: `https://api.zoom.us/v2${endpoint}`,
    headers: {
      'Authorization': `Bearer ${token}`,
      'Content-Type': 'application/json'
    },
    data
  });
  
  return response.data;
}
```

`getValidToken` is the guide's helper that returns the account's stored access token, refreshing it if expired. Calls go to `https://api.zoom.us/v2` plus the endpoint, with an `Authorization: Bearer` header and `Content-Type: application/json`.